**Can I hook up GitHub for Claude Code cloud sessions without leaving my terminal?**

*I use `gh` all day. Is the browser sign-in mandatory?*

No. If you already use the GitHub CLI (`gh`), run this inside the Claude Code CLI:

```text
/web-setup
```

It connects GitHub for cloud sessions, which run Claude Code on cloud infrastructure instead of your machine, and it takes the place of the browser steps. You need the Claude Code CLI for this route.

On Team and Enterprise plans there is an extra condition: `/web-setup` is available only after an Owner turns on Quick setup. Cloud sessions themselves are available on Pro, Max, Ultra, and Team plans, and to Enterprise users whose seat includes Claude Code.